`computer-use-demo`, a directory in the `anthropics/claude-quickstarts` GitHub repository, is the reference implementation for Claude's computer use tool and a complete working example. Its Dockerfile defines a containerized environment suitable for computer use. It also holds implementations of the computer use tools and an agent loop in `loop.py`, which calls the Claude API and runs the tools. A web interface covers the container, the loop and the tools.